Developing for Inference hooks means building the AI security server, the HTTPS service that Anthropic calls for an allow or deny verdict on a Claude Enterprise organization's governed requests. Four topics define the work: the request and verdict schemas, signature verification, operational semantics, and integration patterns. On signatures, each request is signed according to the Standard Webhooks specification once the organization generates its signing secret, which lets the server confirm that the request came from Anthropic.